**The order of events in a whole-application EFS setup**

Setting up Enterprise Frontier Safeguards (EFS) with one user profile for an entire application is largely a matter of sequence. The account below assumes Claude Platform, a No answer to the question about end users, a platform that holds its key and bucket, and no approved user profile yet.

Organization setup opens the sequence. A team that hasn't set up its organization does so before seeking approval, and it carries out the workspace step in the Claude Console.

The end-user question belongs to that workspace stage. There are two points at which the Console might raise it: while you create a workspace with EFS on, or while you turn on EFS for the workspace. Neither point guarantees the question, so a team should notice whether it appeared. If it never did, the team creates an `application` user profile and requests EFS approval.

Where the question did appear, choosing **No** with EFS selected leaves the team with a profile that the Console created or selected, marked as non-promptable. A waiting period follows, because the team still needs Anthropic's approval of that profile.

Verification has a fixed window, bounded on both sides. It opens once the approval has been given and closes when real traffic begins. Inside that window the team sends test requests and inspects its bucket, where the arrival of new objects is the result to look for.